# Design note: offering a Claude Agent SDK agent as a web service

**Goal.** We have a TypeScript agent, built on the Claude Agent SDK, that fixes failing tests when run as a script. We want teammates to use it through a browser. That makes it both an interactive UI and a deployed service, and each role raises its own design question.

**Showing progress.** A complex task can chain dozens of tool calls across many turns, where a turn is one pass through the agent loop. We will enable streaming so that the page displays Claude's text and its tool calls live as the loop runs.

**Choosing where it runs.** Anthropic's guide "Hosting the Agent SDK" covers both container and serverless deployments. We have not picked one yet, and the guide is our starting point for either option.

**Keeping sessions.** Our script captures the session ID from the `init` system message so that it can resume later:

```typescript
if (message.type === "system" && message.subtype === "init") {
  sessionId = message.session_id;
}
```

For the service, we also want the sessions themselves kept in infrastructure we operate. The SDK feature for that is session storage, which persists sessions to our own backend.

**Decisions.**

1. Enable streaming for the browser UI.
2. Adopt session storage, writing to our backend.
3. Compare the container and serverless guidance before choosing a platform.

**Open question.** We still need to decide which of our existing backends will hold the sessions.